**IdP switch procedure for Claude and Claude Console: order of steps**

The identity provider (IdP) switch, for organizations that already have single sign-on (SSO), runs in this order:

1. Disable SCIM pushes from the current IdP (if applicable).
2. Switch provisioning mode to "Invite only" (if applicable).
3. Delete the SCIM directory (if applicable).
4. Delete the SSO connection.
5. Verify the deletion.
6. Set up the new IdP for SSO and provisioning.
7. Re-enable provisioning (if applicable).

SCIM here refers to automatic user provisioning that syncs users from the IdP.